# How to create, change, and delete your writing style guide in Claude for Outlook

The Claude for Outlook add-in (Pro, Max, Team, and Enterprise plans) can keep a style guide, a written description of how you write that makes drafts match your sentence length and formality register.

**Create the guide**

Either say yes when Claude asks during setup, or open Settings, select "Learn my writing style" under Writing style, and confirm. Claude then reads your recent sent mail once and writes the guide. It reads sent mail for this purpose at no other time, although it may still read sent messages for a different task, such as drafting a reply.

**Change the guide**

There are three ways:

- Select "Learn my writing style" again.
- Edit the guide yourself in Settings.
- Tell Claude in chat how drafts should sound. The change appears in a card and is saved only if you allow it.

Claude suggests changes like these while "Let Claude suggest improvements" is turned on under Instructions in Settings.

**Control how drafts end**

A draft usually closes with the sign-off recorded in your guide. With no guide, or a guide that is silent on the point, Claude usually writes a short closing and your first name, even when Outlook adds your signature underneath. A guide that says you don't sign off produces drafts with no sign-off. To get a different ending, tell Claude.

**Delete what was learned**

Under Writing style in Settings, select "Delete what Claude has learned about my writing". This removes the style guide, Claude's scratchpad, and what Claude learned from your edits on this device.